# Questions a security reviewer asks about Claude Tag data

Claude Tag is the product through which Claude works in a Slack workspace.

**What does Anthropic store for a paired workspace?**
Eight categories: session transcripts; memory notes; routines (scheduled and run-once tasks) with instructions and run history; workspace and channel scopes with their settings; bundles and connectors; the links between members' Slack and Claude accounts along with their tokens; artifacts, meaning pages a session published to claude.ai; and the installation credential, the token with which the Claude app reads and posts in Slack.

**Who owns the bundles, connectors, and credentials?**
The organization does. They are set up for Claude Tag but don't belong to an individual Slack workspace.

**Are guests' messages recorded?**
Yes. Messages from other people in a conversation with Claude, guests included, become part of the session transcript. Anthropic holds them as your organization's data.

**Can someone pull content back by editing or deleting it in Slack?**
No. A transcript that already includes a message or file keeps it, whatever later happens to the Slack version.

**Does our custom data retention setting for chats, projects, and artifacts cover all this?**
Only in part. Claude Tag transcripts and memory fall outside that setting. Artifacts published by a Claude Tag session fall inside it, under the same retention rules as the organization's other shared artifacts.

**Could another retention period delete Claude Tag sessions?**
It could. If the organization has a retention period that covers cloud sessions, that period can delete Claude Tag sessions too.